**Defaults versus guidance for compaction and memory**

Compaction (beta, `compact_20260112`) and the memory tool (`memory_20250818`) on the Claude API both come with default behavior that is enough to get started. Results beyond that depend on the developer. How good a compaction summary is, and how useful the notes that land in memory are, both rest on the guidance provided. For compaction, this can mean replacing the default compaction prompt so the summary preserves what the agent needs. For memory, it means guiding what the agent writes to `/memories`.